A new hire on a bike-share operations tool reads the code that starts the dispatch assistant and finds three calls that name the same assistant in different ways. He wonders whether two of them are leftovers.

All three are valid in Managed Agents on Claude Platform. A session is a stateful interaction with a pre-created agent, and its `agent` parameter accepts three forms. These are the values passed to `client.beta.sessions.create()` in the Python SDK, alongside `environment_id`:

```python
latest = agent.id
pinned = {"type": "agent", "id": agent.id, "version": agent.version}
tweaked = {"type": "agent_with_overrides", "id": agent.id, "model": "claude-opus-5-6"}
```

The plain string ID runs the agent's latest version. The object of type `agent` with an explicit version pins the session to that version. The object of type `agent_with_overrides` replaces parts of the configuration for that one session and creates no new agent version.